**I work on AI products and tend to read safety claims closely. What did Anthropic actually say Alexa+ gains on the safety front by using Claude?**

Anthropic's claim was that Alexa+ "is able to take advantage of our best in class capabilities, such as our advanced jailbreaking resistance." Jailbreaking means trying to get an AI model to bypass its safeguards, so resistance to it is the ability to hold up against such attempts. That was the specific example Anthropic named. The company framed the point as consistent with its commitment to trust and safety, and its Alexa+ case study headlines it as "Best-in-class jailbreaking resistance and advanced safety capabilities." For a careful reader, the thing to note is attribution: "best in class" is Anthropic's own characterization of its capabilities, made when announcing that Claude models are helping power Alexa+.